After the Claude API calls have left the sandbox, another organization's API keys may still be lying where you first found them. Remove each one, then run the original search again to confirm two things: sandbox code makes none of the calls you listed for moving, and no other organization's API key is left. In a Claude Managed Agents (beta) `limited` sandbox migration, that search covers the files, repositories, agent prompts and deployments that sessions use, along with vault credentials, which you check for API keys from any Claude organization.